Nothing reaches the model when a Messages API request sets text or an image in front of a late result, the extra `tool_result` that an async tool call gets once its first answer was `status: "running"`. The API turns the request down before Claude is called, so the thing to correct is the arrangement of `messages`. Error handling code sees HTTP status 400 with the type `invalid_request_error`, and the message text contains `` `tool_result` blocks must come before other content ``.